The term multiagent orchestration, as used in Claude Managed Agents (beta), describes one session in which the agent that the session runs coordinates other agents to finish complex work. All of the coordination happens inside that same session. The participating agents can act in parallel, and each one holds its own isolated context. That separation and parallelism help raise the quality of the output, and they can also shorten the time to completion.